**Q: If I leave out both the aligner and the genome in nf-core/rnaseq, each one falls back to a default, doesn't it?**

Only the aligner does. In the parameter table for nf-core/rnaseq 3.22.2 that the nextflow-development skill in Anthropic's Bio-Research plugin provides, `--aligner` defaults to `star_salmon`, and its other options are `star_rsem` and `hisat2`.

The `--genome` parameter has no default. The values the table lists for it are `GRCh38`, `GRCh37`, `mm10` and `BDGP6`. The skill's minimal run reflects this difference, since it sets the genome explicitly and omits `--aligner`:

```bash
nextflow run nf-core/rnaseq -r 3.22.2 -profile docker \
    --input samplesheet.csv --outdir results --genome GRCh38
```